**Q: Our Claude Code sessions go through a Claude apps gateway, and I gather the attribution block changed. What happened, and how do we get rid of the block, including for people on the desktop app?**

Claude Code 2.1.299 added a field to the attribution block in Claude Code sessions behind a Claude apps gateway. To remove the block, set:

```bash
CLAUDE_CODE_ATTRIBUTION_HEADER=0
```

The same release added support for turning the attribution block off in Claude Desktop's Code tab. For that case, set `CLAUDE_CODE_ATTRIBUTION_HEADER=0` in the `env` of the Claude apps gateway's `code` policy.